# Worked example: planning a video review MCP App on a custom connector

A team's MCP App has two views, each a rendered instance of its UI in Claude. One view embeds the team's player from `https://player.example.com`. The other embeds nothing and records voice comments. The server is a custom connector, meaning that users add it by URL. Embedded sites for custom connectors reach a limited set of organizations, and not every conversation.

**The origin list.** The draft `frameDomains` names five origins. On a custom connector, the view gets either all origins declared in an accepted form or none. Claude can also ask the user again, for instance in a new conversation, or after the team declares an origin that the user hasn't seen listed. The team trims the list to what the player needs and keeps it stable.

**The voice comments.** When Claude allows an origin for a view, the camera, microphone, location and clipboard write become unavailable to that view and to the sites in it, even when `_meta.ui.permissions` requests them. On a custom connector, the team has to plan for every view to lose them, so the recording view needs a text alternative. A directory connector wouldn't remove the concern: once its listing allows an origin, plan for its other views to lose the features too.

**Checking at run time.** After `app.connect()` resolves, the view's script reads `app.getHostCapabilities()?.sandbox?.permissions`, in which each key names a granted feature. Claude on mobile doesn't report them.

**The player.** The team expects `Element.requestFullscreen()` to fail in views and in embedded sites, so the layout has to work without the player's full-screen button.